To block migration agents from running banned commands inside their loops, a human copies a ready-made list of deny rules into the repository that is being migrated to a new language. The destination is that repository's `.claude/settings.json`, and the command is:

```
cp templates/settings.json <target repo>/.claude/settings.json
```

The template being copied comes from Anthropic's Claude Code Migration Kit, published on GitHub as anthropics/code-migration-kit-with-claude-code. Installing it is the human's job in the kit's process.